**Self-test: the `Origin` header and the Claude API**

A browser that calls the Claude API directly makes a cross-origin (CORS) request, which must include `anthropic-dangerous-direct-browser-access: true`. Answer each question before reading the response below it.

**1. A nightly script on a server never sends that header. Does it need to?**
No, provided its requests have no `Origin` header. The header rule and the block on browser requests apply only where `Origin` is present. Server-side HTTP clients normally omit `Origin`, while browsers add it.

**2. A reverse proxy copies a browser's request to the Claude API without changes. Is this server traffic?**
The API sees it as browser traffic, since the copied request retains the browser's `Origin` header. The back end should create a new request of its own.

**3. Name two settings that block browser requests even when the header is sent.**
HIPAA readiness and legacy zero data retention (Legacy ZDR). They are among the organization and workspace settings that have this effect.

**4. Where in the Claude Console can an admin override that block?**
Nowhere. No Console setting overrides it.

**5. What response does a blocked request receive?**
A 401 with the type `authentication_error` and a message that starts with `CORS requests are not allowed for this Organization`. The API returns it even though the credential is valid.

**6. The proxy from question 2 belongs to an organization with one of those settings. What happens, and what is the fix?**
Its forwarded requests are blocked with that 401. Once the back end builds fresh requests with no `Origin` header, the block no longer applies to them.